More daily messages than an individual plan allows, priority during high-traffic periods, and use of the latest, most advanced Claude models all come with a university-sponsored account. Anthropic calls this plan Claude for Education. A student who needs a higher message allowance for coursework gets it by using the university account rather than an individual plan. The exact feature set can vary, because each university may adjust features or apply its own policies, and campus IT staff can explain what applies locally.